To learn which Claude products and which days a Smart Report (an aggregate analysis of organization usage) examined, look at its `claude_insights_report_triggered` activity from the Compliance API endpoint `GET /v1/compliance/activities`. A report limited to Claude Code shows "cc" in `products`, and other example values are "chat" and "cowork". If all products are covered, `products` is empty. The first and last days of the range, when specified, are ISO 8601 dates in `start_date` and `end_date`.

```json
{
  "type": "claude_insights_report_triggered",
  "products": ["cc", "cowork"]
}
```